**Q: My understanding is that Claude's Personal Finance feature doesn't show ads or pitch its own credit cards. Is that correct?**

Yes. Personal Finance in Claude, the feature for asking questions about connected bank and card accounts, has no ads and no sponsored recommendations, which is also true of the rest of Claude. It doesn't offer credit cards, loans, or savings accounts of its own either.

Anthropic gave its reason when it announced the feature on November 5, 2026: the point is that "your money questions get a straight answer." Someone who asks Claude how much interest they've been charged this year, for instance, won't see a sponsored card recommendation placed beside the total.